# The Notion Connector in Claude Tag

In Claude Tag, people address Claude as `@Claude` in channel threads. A connector is how an organization gives Claude access to an outside service. The Notion connector lets Claude read and search a Notion workspace and ground its answers in that material. This works in any channel where the connector is on.

Three properties define this connector.

**It uses Claude's own credential.** Claude does not sign in to Notion as the person who asked the question, or as any other person. It connects with a credential that belongs to Claude.

**It calls Notion's HTTP API.** The connector is not an MCP (Model Context Protocol) server. It is also separate from the personal connectors that a member sets up on claude.ai. Someone planning a Claude Tag rollout should treat it as its own kind of connection, with its own setup.

**It is meant to be paired with a plugin.** The connector provides access to the API, while the Notion plugin from Anthropic's plugin marketplace tells Claude how to call that API. An admin who wants Claude Tag to work with Notion installs both.

Consider a team that keeps its onboarding notes in Notion and wants Claude to answer from them in a help channel. The admin adds the Notion connector, pairs it with the Notion plugin, and makes sure the connector is on in that channel. When a teammate then asks Claude about onboarding, the requests to Notion's HTTP API carry Claude's credential rather than the teammate's.